**Context editing without advance warning on Claude Sonnet 5.6**

Context editing can remove old tool results from a conversation through the `clear_tool_uses_20250919` strategy. Claude 5.5 and earlier models are warned before the clearing happens, while Claude Sonnet 5.6 is not, and it might call its tools to fetch the same results again. A second risk is shared by Claude Sonnet 5.5 and Claude Sonnet 5.6: either can make up values that were cleared. Confirm that the agent holds on to the results it still needs.